**Workspace Limited Developer and Terraform logins**

Workspace Limited Developer is a workspace role that counts as a developer role when a login drives the Anthropic Terraform provider on the Claude API. Because a login acts with the signed-in person's role, creating, changing or destroying agents, deployments, vaults, vault credentials or environments takes at least developer level. The role may be held in the organization or in the workspace where the login acts. People with a lower role, such as user or billing, can read those Claude Managed Agents resources, and the API refuses their changes.